Each morning, an engineer at a warehouse robotics vendor downloads Access Transparency events and eyeballs them against yesterday's file. That habit proves nothing cryptographically. `axt-verify run`, the scheduled command of Anthropic's open-source verifier for the transparency log (beta), replaces it with a fixed sequence:

1. It fetches the latest checkpoint, the signed statement committing to all log entries, and verifies its signature and origin line.
2. It proves that the log is an append-only extension of the checkpoint the previous run saved.
3. It pages through the Access Transparency events on the Activity Feed.
4. It rebuilds each event's leaves (the event's form as a log entry) and verifies an inclusion proof against them.
5. It compares any event it verified before with what it recorded then.
6. It saves the new checkpoint and its progress to the `--state` file, where the next run starts.